Two conditions govern token-by-token streaming of the analyst's replies. The installed `@anthropic-ai/sdk` must be at least version 1.0, which provides `event_deltas` (token previews on a Managed Agents session event stream) and `accumulateManagedAgentsEvent`. Access also depends on the organization, since token-preview streaming is gated per org during the rollout of the 2026-07-01 update. Both conditions apply to the Chat SDK × Claude Managed Agents quickstart in the anthropics/claude-quickstarts repository.